**Doesn't AdWhispr's budget-reallocation just shuffle money between campaigns on its own?**

It does not act on its own, according to the Claude marketplace listing for the AdWhispr Ads & Marketing Agent plugin. The listing says that `budget-reallocation` moves ad budget from losers to winners "with evidence and explicit approval", so a shift is backed by evidence and has to be explicitly approved. The item is meant for cases such as when a user asks where to shift budget, wants to scale what works, or wants to cut what does not.